**My ingestion script counts characters, not tokens. What's a rough cap for Claude Opus 5's context window?**

Use about 2.5M Unicode characters. Claude Opus 5 has a 1M-token context window, and on the current tokenizer, which was introduced with Claude Opus 4.7, 1M tokens corresponds to roughly 2.5M Unicode characters or 555k words.

If your script was tuned on an older conversion, revisit it. The figure of about 750k words per 1M tokens applies to models from before that tokenizer and overstates what Claude Opus 5 can hold by nearly 200k words. All of these conversions are approximations, so treat 2.5M characters as an estimate rather than an exact boundary.